**Q: While an action runs in the Claude Agent SDK email-agent demo, how can it post to the chat, alert the user or log something?**

The `ActionContext` passed to the action's TypeScript handler covers all three. To inject a message into the chat, call `addUserMessage`, `addAssistantMessage` or `addSystemMessage` with a content string.

Notifications go through `notify(message, options?)`. Its optional `priority` is `"low"`, `"normal"` or `"high"`, and its optional `type` is `"info"`, `"success"`, `"warning"` or `"error"`.

Logging uses `log(message, level?)` with the level `"info"`, `"warn"` or `"error"`. Note the spelling difference: `notify` takes `"warning"`, while `log` takes `"warn"`. All of these methods return `void`.

```typescript
context.addAssistantMessage("Reminder sent to ACME Corp.");
context.notify("Invoice is overdue", { priority: "high", type: "warning" });
context.log("Invoice is overdue", "warn");
```